The `k12-lesson-differentiation` skill for Claude for Teachers uses the Learning Commons Knowledge Graph connector when it is connected and remains fully functional when it is not. That connector gives Claude access to academic standards across all 50 states. During Step 0, the skill's routing step, Claude is told to check whether the connector's tools, for example `find_standard_statement`, are available in the conversation. The result of that check determines which path Step 2 follows.